**Can this browser capture the screen for a Zoom meeting?**

Screen capture support varies between browsers, so an app using the Zoom Meeting SDK for Web can test for it in code. Two conditions must both hold: the `navigator.mediaDevices` object is present, and it carries a function named `getDisplayMedia`. The partner-built Zoom plugin for Claude gives this feature detection in its browser-support reference:

```javascript
const hasScreenShare = navigator.mediaDevices && 
                       typeof navigator.mediaDevices.getDisplayMedia === 'function';
```